**How to give a Claude team a different name**

Suppose a company rebrands and its Claude team still carries the old name. On a Team or Enterprise plan, someone with the Owner role can fix this in three actions: click "Update" beneath the existing team name, enter the replacement, and confirm with "Save." All of these steps start from the page at Organization settings > Organization.